**Q: I've been reading MCP spec changelogs for a while and they sort things into Major, Minor and Other. Do I dig through those to find retired features?**

That picture predates SEP-2596 (Final, created 2026-04-17). The SEP introduced two standing headings, "Deprecated" and "Removed", in the Model Context Protocol specification's `changelog.mdx`. They sit alongside the Major/Minor/Other groupings, which remain.

When a deprecation is scheduled, the changelog of the revision carrying it gains an entry under "Deprecated". When a removal decision is taken, that revision's changelog gains an entry under "Removed", linking to the deprecation SEP and to the last Final revision in which the feature was present.